**One code execution class for everything?**

*I figured the newest date wins, so I was going to use `CodeExecutionTool20260521` for both Agent Skills and programmatic tool calling in my Java project.*

Pick the class by feature, because the Anthropic Java SDK pairs each one with its own version. Agent Skills use `CodeExecutionTool20260521`, together with `ContainerParams` and `SkillParams`. Programmatic tool calling, where code execution calls your tools, uses `CodeExecutionTool20260120`, and the tool's allowed-caller constant carries that date too: `Tool.AllowedCaller.CODE_EXECUTION_20260120`.

So your choice is right for the skills part of the project, and the programmatic part takes the `20260120` class. Both features are non-beta in the Claude API's Java SDK, which means both kinds of request go through `client.messages()`.